Ahead of a design review, a solutions architect at an insurance broker has to show her colleagues how the login handshake works and how the company's Salesforce records relate to one another. She would rather not draw boxes and arrows by hand.

Cirra AI Salesforce Admin, a plugin in the Claude marketplace, has a skill named sf-diagram that creates Salesforce architecture diagrams. It uses Mermaid for the diagrams and has an ASCII fallback.

The plugin's listing says to use sf-diagram when visualizing OAuth flows, data models (ERDs), integration sequences, system landscapes or role hierarchies, among other subjects. For her review, the login handshake falls under OAuth flows and the record relationships fall under data models. If the discussion moves on to how connected systems exchange calls, integration sequences and system landscapes are listed uses of the same skill.